**Q: Several admins can edit our MCP tunnel setup on Claude Platform. Any way to make our identity provider's session rules apply to them?**

Yes: enable SSO (single sign-on) for your organization. This is a recommended hardening step for MCP tunnels, a research preview feature on Claude Platform.

The reason lies in where the settings are administered. Tunnels, federation rules and service accounts are all managed in the Claude Console, so the admins who sign in there are the people able to change them. Once SSO is on, your identity provider's session controls are enforced on those admins. That puts the people who can alter a tunnel, a federation rule or a service account under the session policy you already run.